Signing in, linking, choosing a program and answering prompts: that order takes a company from a software vendor's link to a submitted application. The sign-in is to the company's Claude organization, by an Organization Admin, since individual accounts are excluded. Next, **Link profile** connects the organization with the user profile held at the vendor. After that, the admin picks **Enterprise Frontier Safeguards**, a beta program, among those on offer, starts the application and works through its prompts. All four actions happen in the Verification Portal, where Anthropic takes program applications.